Forward proxy credentials are best avoided for a Claude Enterprise MCP tunnel. When the network's forward proxy requires them, prefer a proxy rule that lets the tunnel stack through without any. On Helm, keep credentials out of the `HTTPS_PROXY` address, because the pod spec and the Helm history both store it. A credential-free entry in `values.yaml` looks like this:

```yaml
- {name: HTTPS_PROXY, value: "http://proxy.example.corp:3128"}
```